`amount` is the innermost value of a Claude Managed Agents deployment budget, and it is counted in cents. It sits beside `currency` under `max_list_cost`, inside a `budget` whose `type` is `limit`. The value is written as a quoted string. The Field monitor quickstart sets it like this:

```yaml
budget:
  type: limit
  max_list_cost:
    currency: USD
    amount: "500"
```

With `currency: USD`, the string `"500"` means 500 cents, so the cap is $5 and not $500.